Sunita coordinates volunteers for a community garden using Claude's Free plan. She had Claude build a small sign-up tool, and now she wants the tool to keep its own data and link to an app she already uses.

Her tool is an artifact, a piece of work such as a dashboard or interactive tool that Claude opens beside the conversation. The Free plan lets her create artifacts in a chat, but her two new wishes are separate features with narrower availability. Connecting your apps to an artifact is available on Pro, Max, Ultra, Team, and Enterprise plans. Storing data in an artifact is available on the same five plans. Neither is included on Free.

To use either feature, Sunita needs one of those five plans. Artifacts on any plan also require Cloud code execution and file creation to be turned on.